Seven platforms serve Claude Fable 5.1, and the model ID to send depends on which one receives the request.

- `claude-fable-5-1`: the Claude API, Claude Platform on AWS, Microsoft Foundry, Claude Models on Google Cloud (Google managed) and Claude Models on Google Cloud (Anthropic managed)
- `anthropic.claude-fable-5-1`: Amazon Bedrock
- `global.anthropic.claude-fable-5-1`: Amazon Bedrock (bedrock-runtime)

Claude Platform on AWS belongs to the first group. Despite the AWS name, it takes the unprefixed ID, and only the two Amazon Bedrock platforms add a prefix.